`reply-in-conversation` is a skill of the Conversations & SMS for GoHighLevel plugin, published by MakeBox on the Claude marketplace. It writes an answer inside one GoHighLevel conversation, drawing on the whole thread. The channel can be SMS, email, WhatsApp, Instagram, Facebook or live chat. The answer is sent only after approval.